**Using short route keys such as `wiki` in an MCP tunnel**

A short key like `wiki` in the proxy's `routes` map matches only if the proxy knows which suffix to remove from the hostname it receives. In Claude Platform MCP tunnels, a research preview feature, that suffix is the tunnel's assigned base domain, and it is configured in `tunnel_domain`.

```yaml
tunnel_domain: <tunnel-domain>
routes:
  wiki: http://10.0.0.5:8080
```

Leaving `tunnel_domain` empty rules out such keys, and each route then has to be written as the complete hostname, matched exactly.